**Only the newest reminder should reach the model**

After every round of tool results, an agent loop on the Claude Messages API may want to say "the user hasn't heard from you in a while." Sent repeatedly as ordinary messages, those lines would accumulate, though the model needs just the most recent one. What the loop wants is an operator-level note that is shown for one turn, is free afterward, and requires nothing to be deleted from `messages`. That behavior is provided by the turn-scoped system message, a form of mid-conversation system message.